**Q: Inherited a codebase that calls Claude via Google Cloud. No console access yet. Can the code tell me which service it uses?**

Yes, look at the name of the SDK client. If the name includes Vertex, as `AnthropicVertex` does, the code talks to Claude Models on Google Cloud (Google managed), where Google operates the models on Agent Platform, formerly Vertex AI. If the name includes `GoogleCloud`, the code uses the Anthropic managed service, where Anthropic operates the Claude API. Searching the repository for those two strings is a quick way to find the client before you choose which setup steps to follow.